**Briefing: rate limits in the Zoom plugin's team-chat skill**

Anthropic's GitHub repository `anthropics/knowledge-work-plugins` includes a partner-built Zoom plugin, a Claude plugin for planning, building, and debugging Zoom integrations. According to its README, the plugin helps choose the right Zoom surface, shape implementations, debug failures, and route into the right Zoom references without making the user read the whole doc tree first. One of those references belongs to the team-chat skill and covers rate limits. It sits at `partner-built/zoom-plugin/skills/team-chat/references/rate-limits.md`.

A rate limit is a cap on how many requests a client may send in a period of time, and a client is throttled when a service holds back or refuses its requests for exceeding the cap. The reference's opening statement is short: "Rate limits vary by endpoint and account." A limit observed on one Zoom endpoint therefore need not apply to another endpoint, and two accounts may face different limits.

Its advice is conditional, introduced by the words "If you get throttled". For a Zoom Team Chat integration in that position, the reference recommends three remedies. The first is to add retries with exponential backoff, meaning that a failed request is tried again after a wait that multiplies with each attempt. The second is to batch work where possible, grouping it instead of handling each piece separately. The third is to avoid calling list endpoints repeatedly, and the method it names for this is caching the results. List endpoints are those that return collections of items, and a cache is a stored copy of an earlier response that can be reused.